**Q: We want one access group's connector usage. All I have stored is the group's plain UUID. Will that work, and does it count whoever is in the group now?**

The UUID works. On the Claude API's `GET /v1/organizations/analytics/connectors` endpoint, the `rbac_group_id` filter accepts either a bare group UUID or the tagged id, `rbac_group_...`, as emitted in responses and by the spend-limits API.

```
GET /v1/organizations/analytics/connectors?date=2026-06-01&filter[]=rbac_group_id:{id}
```

Membership is judged at the time of usage, not at the time you query. The filter matches users who held the RBAC group at any point during each covered UTC day, which is called time-of-usage attribution. Someone who left the group partway through a day still matches for that day. The endpoint needs a Claude Enterprise plan and a key with the `read:analytics` scope.